The `documentation` skill belongs to the Engineering plugin in Anthropic's GitHub repository anthropics/knowledge-work-plugins, where it lives in the file engineering/skills/documentation/SKILL.md. A skill in this plugin is domain knowledge that Claude draws on. This one exists to write and maintain technical documentation, and its stated aim is documentation that is clear and maintainable and suited to different audiences and purposes.